**Node frontend team, Ruby backend team, both calling Claude. How different is the middleware syntax between the two SDKs?**

Registration looks the same in both, and forwarding differs. Middleware is a function that intercepts requests and responses, and it passes each request along by calling the next handler. The Anthropic TypeScript SDK writes that call as `next(request)`, whereas the Anthropic Ruby SDK writes it as `call_next.call(request)`.

To register several middleware, both teams pass `middleware: [first, second]` when they create the client. The behavior around the forwarding call is also shared: code placed before it runs on the way out, code placed after it runs on the way back, and the middleware returns that call's response or a replacement.